REVIEW.md in anthropics/anthropic-sdk-java flags as Important a new runtime check of an API response (a model's tool input included) or a new runtime type check of input the caller's types cover, where the code could go on without it. A clearer error for a value that would fail anyway is not a reason, nor is idiom or robustness. Exempt are null checks on optional values, values deciding security or permission questions, a tool runner parsing tool input into the tool's declared type, and reading into an error body that may not be an object where the read would otherwise throw, with the fields read passing through as-is.